**Briefing memo: what a pilot of self-hosted Claude Managed Agents involves**

To the infrastructure team:

Before we can start, we need access, because self-hosted Claude Managed Agents is not open by default. The request goes to our Anthropic account team. Anyone who belongs to a Claude Console organization that already has access can skip the request, sign in to the Claude Console, and switch to that organization.

**What we would operate.** Three pieces become ours to run: the server, the server's database, and the sandboxes. Programs called workers collect work from the server and carry out the agent's shell and file tools inside those sandboxes.

**What still leaves our network.** The model calls are answered by a service called the inference provider. Each call carries the conversation up to that point, including prompts, tool inputs, and tool results. The provider is the Claude API unless we configure another, and that is the only case in which the server connects directly to Anthropic. If we pick Microsoft Foundry, the server connects to Foundry instead, but Anthropic continues to operate the model and process the calls.

**Where our own controls matter.** The server connects to a defined list of destinations, and that list says nothing about workers. A worker can reach whatever its container, VM, or other sandbox is allowed to reach, and each command that an agent runs through it has identical access. Limiting agent commands therefore means limiting the sandbox network. If we also run the optional egress gateway, it opens its own connections to the hosts that we list for it and sends those hosts the credential values that we stored for them.